**Q: My streamed Claude output from Amazon Bedrock prints a word or two per line and looks broken. Is Bedrock inserting line breaks?**

If you are calling `print(chunk)`, the extra breaks come from Python. The `print` function automatically adds a newline after each call, and `converse_stream` delivers text in small chunks, so every chunk lands on its own line. Pass `end=""` to remove that automatic newline:

```python
for event in response["stream"]:
    if "contentBlockDelta" in event:
        chunk = event["contentBlockDelta"]["delta"]["text"]
        print(chunk, end="")
```

Here `response` is the result of your `converse_stream` call, and `contentBlockDelta` events are the ones carrying generated text. With `end=""`, each chunk is printed directly after the previous one, so the streamed text appears naturally.